A document type that a law school clinic never lists during setup gets only a generic first pass from `/draft`, the drafting command of the legal-clinic plugin in anthropics/claude-for-legal. Listed types get a template to start from instead. The list consists of the 3-5 documents students write most often in each practice area, with the professor's existing templates ingested and missing ones recorded as templates to build. Collecting it is the job of the 1-2 minute "Practice-area templates" step, Part 5 of the `cold-start-interview` skill.